**What is "Office Hours with Boris Cherny"?**

Office Hours with Boris Cherny is an interview series hosted by Boris Cherny, Creator of Claude Code at Anthropic. He talks with technical leaders to find out what is changing for their teams as they rethink how they work with AI. The subjects range from how those teams are building with Claude Code to organization design and the shifting workflows that come with it. One installment, titled "Asynchronous coding and the end of the IDE with Spotify," features Niklas Gustavsson, Spotify's Chief Architect and VP of Engineering, and was published with a full transcript.